The flagship advisor pairing on Anthropic's coding benchmark landed about on the executor model's own effort curve. In that pattern a cheaper Claude model (the executor) runs the loop and consults a frontier model (the advisor) on hard decisions, and here the advisor bought roughly what more effort on the executor did. Two measurements should therefore precede the decision to add one: a sweep of effort settings on the executor, and the price of running the stronger model alone.